A real-estate research assistant stays in one long session all day, calling a new helper for each neighborhood. Its developer assumes finished helpers cost no capacity, and wonders how many can accumulate. In Claude Managed Agents (beta), each subagent in a multiagent session runs in a persistent child thread, and a session allows at most 25 child threads. Idle threads count until they are archived.

Archiving the threads that are no longer needed frees room. The endpoint is `POST /v1/sessions/{sid}/threads/{tid}/archive`, or in the Python SDK:

```python
client.beta.sessions.threads.archive(thread_id, session_id=session_id)
```

Two kinds of thread are exempt from the 25: threads of an advisor that the agent consults mid-turn, and the threads of a workflow run. A workflow run, started by an agent with dynamic workflows, has its own limits and handles work with many pieces better than a roster of subagents.